**Q: After a grader fix, our best variant is still number one in the Claude app's eval. That means the hill-climb so far is valid, right?**

A: Only half of the test has passed. In `/claude-api hillclimb`, earlier rounds survive a mid-loop grader fix when two conditions hold after re-grading: the previous best variant still ranks first, and its lead over baseline (the starting version) has held. A variant can stay on top while its margin shrinks into noise. If the lead collapsed that way, or if the ranking had flipped, the prior rounds were tuned to the wrong signal. The move then is to lay out a before/after table of grades and propose restarting the loop from baseline. If both checks pass, keep going.